`data_residency` is the optional data residency configuration of the `anthropic_workspace` resource in the Anthropic Terraform provider. When it is omitted, its three nested settings take these defaults: `workspace_geo: "us"`, `allowed_inference_geos: "unrestricted"` and `default_inference_geo: "global"`. Taking `data_residency` out of a configuration that already had it does not restore those defaults; the workspace keeps its current value.